The preamble of the GNU General Public License (GPL) version 3 explains what it means by free software: "we are referring to freedom, not price." It says the General Public Licenses are designed to make sure users have the freedom to distribute copies of free software, charging for them if they wish. Users are also meant to receive source code or be able to get it, to change the software or use pieces of it in new free programs, and to know they can do these things.